A forestry-management app has one well-known Claude feature, a chat for field crews, and its developer expects a cost review to examine only that. He runs `/claude-api cost-optimize` without mentioning any path and is surprised to see a permit-filing agent and a weekly report script in the findings.

This is the default scope. When the request names no files or directories, a Claude API cost-optimization pass covers every place the project calls the Claude API: request builders, agent loops and batch jobs alike. The agent and the script both call the API, so both are included, and distinct traffic classes (separate workloads, such as interactive and scheduled) are noted along the way.

To limit the pass, he names the files or directories he cares about in the request. Whatever he names becomes the scope.